**Server-side and client-side refusal fallbacks in PHP, side by side**

The Anthropic PHP SDK offers two ways to have a refused Claude request tried on another model. They differ in who performs the retry and where the configuration goes.

| | Server-side | Client-side |
|---|---|---|
| Mechanism | `fallbacks` parameter (beta) | `RefusalFallbackMiddleware` |
| Who retries | The server | The SDK |
| Intended for | Providers with server-side support | Providers without it |
| Model list goes | On the request | On the client |
| Also required | `betas` entry | `BetaFallbackState` per conversation |

For Claude Fable 5.2, the server-side version is a single call:

```php
$message = $client->beta->messages->create(
    model: 'claude-fable-5-2',
    maxTokens: 16000,
    messages: [['role' => 'user', 'content' => 'Outline this report']],
    fallbacks: [['model' => 'claude-opus-4-8']],
    betas: ['server-side-fallback-2026-07-01'],
);
```

The client-side version splits into two arguments, using classes from `Anthropic\Lib\Middleware`:

```php
// given to the client; write the model as that provider's model ID
requestOptions: ['middleware' => [new RefusalFallbackMiddleware([['model' => 'claude-opus-4-8']])]]

// passed for a conversation, where $state = new BetaFallbackState()
requestOptions: ['fallbackState' => $state]
```

Comparing the listings shows what carries over. The middleware's constructor argument and the `fallbacks` argument are both a list of arrays keyed by `'model'`, so moving from one mechanism to the other keeps the structure and at most changes the ID string.

The middleware acts on `->beta->messages` calls. `MantleClient` and `Foundry\Client` fall outside the client-side column: there the developer writes the retry.